**Note to a new maintainer of our TypeScript driver**

You're inheriting a Playwright driver for the beta browser toolset in Anthropic's TypeScript SDK. A few parts look optional but aren't.

The URL rules live in one function, and the request hook calls it too:

```typescript
const ALLOWED_HOSTS = ["example.com", "iana.org"];
const SCHEME_PREFIX = /^[a-z][a-z0-9+.-]*:/i;

// An example, not a production policy.
function isAllowed(url: string): boolean {
  if (url.toLowerCase() === "about:blank") {
    return true;
  }
  const withScheme = SCHEME_PREFIX.test(url) ? url : `https://${url}`;
  const parsed = URL.parse(withScheme.replaceAll("\\", "/"));
  const host = parsed?.hostname ?? "";
  const listed = ALLOWED_HOSTS.some((name) => host === name || host.endsWith(`.${name}`));
  return (parsed?.protocol === "http:" || parsed?.protocol === "https:") && listed;
}

await context.route("**/*", (route) =>
  isAllowed(route.request().url()) ? route.continue() : route.abort("blockedbyclient")
);
```

Don't assume `context.route` catches everything. WebSocket handshakes, redirect hops, and service-worker requests go around it. Keep service workers blocked, and check handshakes and redirects in a hook that observes them. `isAllowed()` returns false for both WebSocket schemes, so swap `ws://` for `http://` and `wss://` for `https://` first.

Uploads are configured at construction. `makeConfirm()` returns our approval callable, which `file_upload` requires, and `urlPolicy` throws a `ToolError` when `isAllowed` fails:

```typescript
import { BetaNodeFilePolicy } from "@anthropic-ai/sdk/helpers/beta/toolsets/node";

const browser = new MyBrowser(backend, {
  configs: { file_upload: { enabled: true } },
  confirm: makeConfirm(),
  urlPolicy,
  filePolicy: new BetaNodeFilePolicy({
    uploadRoots: ["/task/uploads"],
    downloadDir: "/task/downloads",
    exposeDownloadPaths: false
  })
});
```

`MyBrowser` has to implement `file_upload` for this to work. Finally, resist automating what happens in `/task/downloads`. A person chooses whether a downloaded file gets run or read into the conversation.